A developer at a birdwatching app finished a one-time Admin API job, switched the `ant` CLI back to her `default` profile, and considered the admin session closed. A teammate asks whether the `org:admin` credential is really gone.

It is still there. After switching back, the profile she signed in under keeps its credential on disk. If she won't need it for her next admin session, she logs out of that profile by name, which revokes its tokens on the server and deletes the credential:

```bash
ant auth logout --profile admin
```

The teammate's laptop is a different case, since `admin` is the only profile on it and there is nothing to switch back to. He runs the broader command so that `admin` doesn't remain the active profile:

```bash
ant auth logout --all
```

That form revokes the tokens on the server and removes every profile and credential.